**Security reviewer here. With Claude Tag's Google Cloud connection, I assumed the Google token gets dropped into Claude's sandbox so its code can authenticate. Is that how it works?**

It isn't. Agent Proxy exchanges Claude's short-lived identity token and attaches the resulting Google credential to each request at the network boundary, outside the sandbox. A request from the sandbox carries no credential of its own, as in this connectivity check:

```text
curl -sS -o /tmp/resp.txt -w '%{http_code}' https://storage.googleapis.com/storage/v1/b/example-reports
```

The check needs `storage.googleapis.com` under the connection's **Allowed hosts** and the `storage.buckets.get` permission on the bucket. No service account key is stored in Claude either. One limit to plan for is that some Cloud Storage requests don't work through the connection.